Hunting for one customer's login history, the developer of a pottery-class waitlist finds gaps in the Claude Console: a login from two months ago is absent, and some recent entries carry no link ID.

Both gaps follow from what the **User events** tab of an OAuth app shows for signing in with Claude, a beta feature. The tab covers sign-ins from the last 28 days, so older ones aren't there. A sign-in shows a **Connection ID** only if it has one; that ID identifies a sign-in connection, the lasting link between the app and a Claude account, which is made when a user approves offline access. The **Identity** field shows the `sub` from the user's ID token claims when the `openid` scope was used. Opening the app from the OAuth apps page requires the Admin role.